**Thinking blocks and redacted thinking blocks**

Thinking blocks and redacted thinking blocks are two kinds of block that can appear in a response from the Claude API. Both belong to the thinking feature of Claude Platform. They are distinct kinds with distinct names, so an application that reads responses produced with thinking should be written to recognize either one when it arrives.